**Finishing a workspace move: is archiving required?**

*I saved the new default workspace on our Linked billing app and waited a few minutes. What's left, and do I have to archive the one we left?*

Customers' tokens still need attention. Refresh the OAuth tokens of every customer who has a refresh token. Customers without one approve again with the same scope, which means repeating the original approval with their existing user profile and without being unlinked.

Archiving is optional and comes last: do it only if you no longer need the earlier workspace, and only after both groups are handled. Archiving sooner revokes the OAuth tokens of customers in that workspace, and it can't be undone. Linked billing is a beta feature on the Claude API.